The history department's professional development afternoon has a two-hour slot left, and the chair, Dr. Okafor, wants to fill it with something on teaching with AI. Her worry is picking material that runs long and leaves everyone half finished.

AI Fluency for educators, a course on Claude Academy, fits inside the slot. It consists of 4 lessons and 1 quiz, with a listed length of about 1.5 hours, so a two-hour block leaves roughly half an hour for discussion. The course helps faculty, instructional designers, and education leaders bring the 4D AI Fluency framework (delegation, description, discernment, diligence) to course design, learning materials, and teaching practice. Of the three "Start here" courses in the Claude for higher education collection, it is the shortest.